**Q: I've heard the Claude Cookbook has a starter notebook on combining several LLM calls. What's in it, and can I ship its code as is?**

You're probably thinking of "Basic workflows," which Anthropic published in the Cookbook's Agent Patterns category on December 19, 2024. It is a Python notebook that walks through three simple multi-LLM patterns: prompt chaining (sequential steps), parallelization (independent subtasks run at once) and routing (picking a specialized prompt for each input). Each pattern gets one small function, named `chain`, `parallel` and `route`, plus a worked example.

Don't ship it unchanged. The notebook labels these functions as sample implementations whose job is to illustrate the core ideas, and it says outright that they are not production code.